**RNA-seq aligner, machine short on memory. Which one?**

Use hisat2. For the nf-core rnaseq pipeline, the nextflow-development skill in Anthropic's bio-research plugin (knowledge-work-plugins repository) names two aligners. It recommends star_salmon, and it gives hisat2 as the option for low memory. The aligner is one of the pipeline-specific options that the skill tells Claude to confirm with the user before the run, so that is the moment to mention a memory limit. Where memory is not a constraint, star_salmon is the skill's recommendation.